**We're on a Claude Team plan and I assumed I'd set up SCIM from Google Workspace right after SAML. Is that the next step?**

Not on a Team plan. SCIM provisioning, which Google Workspace calls autoprovisioning, is available for Claude only on Enterprise plans and eligible Console organizations. As a Team plan admin you skip that step, and you can use JIT provisioning instead.

The rest of the Google Workspace SSO setup still applies to you. After the custom SAML app, service provider details, and attribute mapping are done, go straight to "User access" in the app settings and enable Claude for the relevant Organizational Units or groups.